**Q: Every Monday I put together a report plus a few slides for leadership. What would that look like in Claude now that Cowork and chat are one app?**

Anthropic's September 16, 2026 announcement illustrates the unified Claude with that scenario. A user asks what moved in the pipeline last week and requests the report plus five highlight slides for a leadership meeting. Claude asks if something is unclear, and the user checks progress from a phone. The report arrives as a doc, and the slides already match it because both came from the same conversation. The user fixes a line, leaves Claude a comment on a slide, and shares it. Scheduled for every Monday, Claude starts the report without being asked. This is an illustrative example, not a customer account.